**Claude Code: "Anthropic profile login expired"**

`Anthropic profile login expired · Re-authenticate your Anthropic profile` is the Claude Code authentication error for an Anthropic profile whose login has ended, and it tells the user to authenticate that profile again. Other variants add a `/login` option. `Login expired · Run /login to sign in again, or re-authenticate your Anthropic profile` offers a new sign-in, while `Anthropic profile login expired · Run /login to use your claude.ai account instead, or re-authenticate the profile` offers a switch to a claude.ai account.